The `budget` of a Claude Managed Agents (beta) session sets a hard dollar ceiling, measured at public list rates. The platform prices consumption continuously, and when the session's list cost reaches the cap, each thread is paused ahead of its next model request. A budget's amount is expressed in cents, so `"500"` means $5. Setting a budget is the recommended method for limiting spend, in place of polling `usage` and stopping the session from application code.